# Where to type a command in Claude Code agent view

Agent view (`claude agents`, research preview) offers three places to act on background sessions: the dispatch input that starts new sessions, a peek reply sent while checking on a session from the list, and the session's own prompt once you attach to it. The goal decides which one fits.

**Set effort or fast mode for upcoming sessions.** Use the dispatch input. Claude Code v2.1.299 made `/effort` and `/fast` typed there apply to the sessions dispatched next, and made `/model`, `/effort`, or `/fast` with no value open a picker.

**Change a session that is working now.** Send `/model`, `/effort`, `/rename`, or `/usage` as a peek reply; v2.1.290 made these four run right away. Other commands follow the v2.1.287 rule and wait for the current turn to end, even those that run instantly at a session's own prompt.

**Stop a session immediately.** Peek and reply with exactly `/stop`, which v2.1.287 made take effect at once.

**Stop only a self-paced `/loop`.** Attach and press `Esc` at the idle prompt. Since v2.1.295, that has ended the loop and shown `Pending wakeup cancelled`. To leave the loop running, press `Ctrl+C` twice, which detaches without touching the pending wakeup. On older versions the first `Ctrl+C` could end the loop silently, and `Esc` did not stop a loop that had moved to the background with its session.

One caution applies to peek replies that cannot be delivered. From v2.1.290, such a reply was no longer saved for the next restart if it began with `/`, or if it answered a question with predefined choices while the session's process was running.